**Procurement brief: line items for Claude Opus 5.6 and Claude Sonnet 5.6**

Finance needs a rate, a purchasing channel and any conditions for each model. Anthropic launched both models on December 21, 2026, with prices in USD per MTok (million tokens).

| | Claude Opus 5.6 | Claude Sonnet 5.6 |
|---|---|---|
| Model ID | `claude-opus-5-6` | `claude-sonnet-5-6` |
| Built for | Long-running agentic coding and knowledge work | Well-scoped coding, agent, and enterprise workloads |
| Input at launch | $4 per MTok | $2 per MTok |
| Output at launch | $20 per MTok | $10 per MTok |

At those rates, a month with 30 MTok of input and 5 MTok of output comes to $120 + $100 = $220 on Claude Opus 5.6, and $60 + $50 = $110 on Claude Sonnet 5.6.

*Channels.* The launch list was identical for the two models: the Claude API, Amazon Bedrock (`bedrock-runtime`), Claude Platform on AWS, Claude Models on Google Cloud (Anthropic managed), Claude Models on Google Cloud (Google managed), and Claude in Microsoft Foundry.

*Condition.* Claude Opus 5.6 launched with a requirement of 30-day data retention. The exception was an organization eligible to use the model with zero data retention (ZDR).

*Optional surcharge.* Fast mode delivers faster output at premium pricing, and engineers turn it on by setting `speed: "fast"`. It launched for Claude Opus 5.6 on both Google Cloud offerings on December 21, 2026. On the Google managed offering, the parameter goes on a Messages API request and Google Cloud sets the prices, so the fast mode rate for that channel has to come from Google Cloud. The $220 estimate above doesn't include fast mode.